A finance lecturer is planning a term that begins with simple option pricing, moves on to models in which volatility changes, and ends with fixed income. Before she builds exercises around a Claude add-on, she needs to know whether it reaches every part of that syllabus.

The `pyvar-derivatives` skill, part of the Pyvar Derivatives plugin in the Claude marketplace, runs pyvar's 62 derivatives-pricing functions on the live pyvar.com API. According to its marketplace listing, these include Black-Scholes and tree options, which suit her opening weeks. For the volatility lectures, the listing names Heston, SABR, Dupire and rough-vol (rough volatility) models. It also lists exotic Monte Carlo options, meaning non-standard options priced by simulation. Her fixed-income block is matched by bonds and duration, along with yield curve functions. She can check each lecture topic against these listed families.